Ordinary-workload and frontier-hard are the two kinds of eval in the measured migrations behind the model × effort walk, a search for the cheapest Claude tier and effort level that meets a quality floor. They part ways at the entry cell, the highest cost-plausible new-generation tier at low effort. On the ordinary-workload eval that cell passes, so the walk steps down a tier. On the frontier-hard eval it misses the floor, and the pass comes one step right, at medium effort on the same tier.